When a catering company's menu agent cancels an ingredient order, the ordering service wants to show which staff member started that agent's session. The developer had been passing a username through as a tool argument.

Self-hosted Claude Managed Agents can supply this in the agent token of each tool call. `actor_sub` is the subject of the caller that created the session. `actor_iss` is the `issuer_url` of the `auth.issuers` entry, the OpenID Connect issuer, that this caller signed in through. The setting `agent_identity.actor.enabled`, `true` by default, decides whether the server adds them.

Label the name "session started by", because neither claim means that the caller approved the cancellation.

The claims are omitted when the issuer's `subject_claim` is something other than `sub` or `oid` and its `stable_subject` is `false`.